**File frames aren't sent in three situations (Inference hooks)**

File frames, the upload requests that Inference hooks (Claude Enterprise; file checks in beta) sends to an AI security server, are skipped for some files:

- Anthropic can refuse a file with no frame, for example one over the organization's size limit.
- Anthropic can let a file proceed with no frame, for example one that no file check covers.
- Anthropic sends no frame when it has to send content and can't read the file. The organization's **Failure handling** setting then decides that file.